An event organizer's tool has Claude search the web for conference speakers. When the search halts midway, the developer is unsure what the next request should contain, especially since the last search call in the response shows no results.

The halt is `stop_reason: "pause_turn"` from the Claude Messages API: the loop that runs server tools reached its iteration limit. For a request without Resumable Messages (beta), the continuation is built this way:

1. Keep the earlier messages.
2. Add the paused response's `content` unchanged as an `assistant` message. A `server_tool_use` block, which is Claude's call to a server tool, stays in even when it has no result block.
3. Put no user message after that `assistant` message.
4. Send the same `tools` as before.

If the response includes a `container`, its ID goes back too. Requests that enable Resumable Messages continue with a resumption token instead.